Long agent conversations read from the prompt cache on every turn, which means they pay the cache read price, the charge for tokens read back from the cache, again and again. Anthropic gives this as the reason that halving that price lowers the cost of most agentic work by about 20%. The claim concerns Claude Sonnet 5.5, whose cache reads dropped to $0.10 per million tokens from a previous $0.20.